**Briefing: controls on the Pliant connector for Claude**

*Subject.* Pliant, a platform for corporate cards and spend management, is listed in the Claude marketplace. The listing lets a user query and manage Pliant spend, card, team and accounting data directly in Claude, within that user's existing Pliant permissions.

*Data access.* Pliant's listing states under its security heading that "Claude only accesses data permitted by your Pliant role."

*Changes.* The same statement says that changes require the user's approval.

*Cards.* Through the connector a user can request cards, change limits, lock or unlock cards, and approve requests. Two of these actions carry a further condition: card requests and limit changes follow the organization's approval rules. A user who asks Claude for a higher limit therefore remains subject to those rules.

*Card and approval tools.* A tool is a named action that the connector makes available to Claude. Among the listed tools that concern cards and approvals are:

- `approve_card_request`
- `approve_limit_change_request`
- `assign_card_project`
- `assign_card_team`
- `claim_card_copilot`

*Money movement.* The listing says, "The connector cannot transfer money or initiate payments." Its tool list does contain `create_transfer_draft` and `create_beneficiary`, and the stated limit holds alongside those two names: by the listing's account, no transfer or payment is made through the connector.